A missing `compose` directory marks a self-hosted Claude Managed Agents release archive as an earlier release. The commands of the Docker Compose quickstart, which starts the server, its database and its workers on one machine, do not match such an archive. Your Anthropic account team supplies the current release on request. If you already run a deployment, move it to the current release by following the guide "Upgrade self-hosted Claude Managed Agents".